`marketplace.json` is the file that defines a plugin marketplace in Claude Code. It holds three things: the marketplace's name, its owner, and one entry for each plugin the marketplace offers. In the file these are the required top-level keys `name`, `owner`, and `plugins`. Every entry in `plugins` carries a plugin source, which tells Claude Code where to fetch that plugin from.